**"Account" in the Claude Opus 5.6 thinking block rule**

An account, which on the Claude API means an organization, sets the boundary for Claude Opus 5.6 thinking blocks. A block works in the account that produced it or in a linked one, and anywhere else the API drops it. Applications that use several accounts should replay every stored conversation through the account where it originated. If conversations need to move among organizations that you own, ask your account team about linking those organizations.